A sales operations lead is comparing plugins for her team and keeps a spreadsheet with one row per plugin and a column for what each one bundles. For the shared AI memory she is evaluating, she needs the exact list of rule sets that come with it.

The Dazzer plugin, listed in the Claude plugin marketplace, delivers Dazzer's rules for using its memory as skills, and it includes seven of them: capturing-what-settles, checking-before-answering, handing-over-documents, keeping-your-place, saving-and-correcting, talking-with-the-person and using-dazzer. The listing calls using-dazzer the entrance to a Dazzer memory. The others cover when work gets captured, how answers come from what is recorded, how whole documents are handed over, how an agent's working place survives a reset, how records are saved and corrected, and how output is written for its reader. Her row also notes the plugin's connection to graph.dazzer.io.